Gabriel's script builds tool names for his warehouse server by joining the department, action, and object, so some names stretch past 70 characters. He has also supplied nothing beyond a name and description for each tool, whether it looks up stock or deletes records. He is about to submit the server to Anthropic.

The Anthropic Software Directory Policy has extra requirements for Model Context Protocol (MCP) servers in Anthropic's Directories, and two of them apply here. MCP tool names must not exceed 64 characters, so exactly 64 is acceptable and his longer names need shortening. MCP servers must also provide all applicable annotations for their tools, in particular `readOnlyHint`, `destructiveHint`, and `title`.

Gabriel should add a length check to his naming script, then go through the tools one by one and supply every annotation that applies, starting with those three.